Client code that fills unused fields with `null` can undo a cost decision on a Claude Managed Agents (beta) agent. Take a `multiagent_20261001` agent whose dynamic workflows were switched off with `workflows: {"type": "disabled"}`. A later update meant only to change something else leaves them off as long as the field is absent from the request. If the request includes the key with a null value, workflow runs become available again. The value to keep out of such updates is `workflows: null`.